**Finding out that a domain claim's migration deadline moved**

When a pending domain claim gets a later or an earlier migration deadline, the change comes from Anthropic staff or an automated process, and it is logged in the Claude Compliance API feed at `GET /v1/compliance/activities`. To compare the old and new dates, read `previous_deadline_at` (before) and `deadline_at` (after); both are optional, nullable date-time strings. The direction appears in `action`: `"shortened"` means earlier, `"extended"` means later, and `"unspecified"` is also possible. A `domain_claim_id` like "dclm_01Ab..." says which claim was affected. The activity type holding these fields is `domain_claim_deadline_updated`.